**My scheduled Claude Managed Agents run is stuck on a tool call that wants approval. I figured it would time out eventually. What am I missing?**

It won't time out. A call with `evaluated_permission: ask` is paused until someone answers, and nobody is streaming a scheduled session, so it waits indefinitely. Build a handler for the `session.status_idled` webhook and register its URL in Console. When it fires, list the session's events and answer each paused call with a `user.tool_confirmation` event. Deny by default unless you have defined a rule for what to allow.

If the deployment uses async tools, that webhook might never arrive. Cover that case with a timer that lists the events of `running` sessions too, and make sure each call is answered only once.